Priya, a backend developer, runs two Claude Code sessions on the same repository from the Claude Desktop app: one refactors the billing module and the other fixes a login bug. Their edits land in the same folder, so she has been cloning the repository a second time by hand to keep the work apart.

The Code tab in Claude Desktop covers this with the **Worktree** option. In a project that is a Git repository, turning on **Worktree** runs the session in its own Git worktree, which is an isolated copy of the project. Priya has to turn it on before she starts the session.

The option is off by default, and with it off Claude works directly in the project folder. That explains her tangled edits. With **Worktree** on for each new session, each task gets its own copy.